`HasUserProfileId` is true when the UserProfileId parameter is not empty in Anthropic's Enterprise Frontier Safeguards (EFS) CloudFormation template for a customer-held S3 bucket. The roles' trust policies use it to choose the external ID they demand:

```yaml
sts:ExternalId: {"Fn::If": [HasUserProfileId, {"Fn::Sub": "anthropic-efs:${OrganizationId}:${UserProfileId}"}, {"Fn::Sub": "anthropic-efs:${OrganizationId}"}]}
```

The longer form confines the roles to calls that Anthropic makes for that one customer. The shorter form opens them to calls for the whole Anthropic organization named by OrganizationId, and those calls can include that company's other customers.